`content_unavailable` is a per-message flag in remote session transcripts from the Compliance API, which Claude Enterprise organizations use. It is `true` when none of the message's content can be returned, for example because the content exceeds size bounds. The flag sits beside the message's `id`, `role`, `created_at`, and `content`. `role` is either `user` or `assistant`, and `content` is an array of blocks of three types: `text`, `tool_use`, and `tool_result`.